`express.json({ limit: "4mb" })` is the body parser setting for a TypeScript MCP server that supports Claude file transfers (an experimental MCP extension) and needs a parser on `/mcp` for lazy authentication. Without the option, the parser refuses a call over 100 KiB. Pair it with an Express error handler that doesn't log the request, since Express can log an unreadable call along with its `requestState`. Servers that don't use lazy authentication should run no body parser on `/mcp`.

```ts
express.json({ limit: "4mb" })
```